"No error at startup, so the lists must agree," reasons the developer of a city-transit alerts agent. Still, the service notices posted at the bare address `example.com` never reach it.

In this Claude Managed Agents (beta) setup, the environment is `limited` and its `allowed_hosts` holds only `*.example.com`, while the `web_fetch` tool's `allowed_domains` holds `example.com`. The check at session creation, which normally rejects tool entries outside `allowed_hosts` with a 400 error, counts `example.com` as within `*.example.com`. The session is created. The wildcard, however, matches only subdomains, so the tool returns nothing from `example.com` itself.

Adding `example.com` to `allowed_hosts` fixes it. The wildcard stays only if the agent needs all subdomains; otherwise exact hosts replace it. The added host also becomes reachable by code in the sandbox.